A Claude API response containing `"workspace_member_deleted"` reports that a user's membership in a workspace was deleted. The string is a fixed label for that kind of deleted object, so every successful removal of a Workspace Member carries the same value. It appears in the `type` field returned by the beta organization endpoint Delete Workspace Member:

```json
"type": "workspace_member_deleted"
```